The LSEG Financial Analytics Plugin, a partner-built plugin in Anthropic's anthropics/financial-services repository, packages LSEG's financial analytics MCP tools into 8 high-level workflows for common financial analysis tasks. Every workflow is run through a command that stitches several tool calls together. Rather than having the user call individual tools one at a time, a single command orchestrates 4-5 tools into a cohesive analysis.